**Q: Quick check: does setting an expiry on a Claude file upload guarantee the file is deleted at that time?**

No. In the Claude Files API, `expires_in_seconds` sets when a file expires, anywhere from 3,600 seconds (1 hour) to 7,776,000 seconds (90 days) after upload. Once that point passes, a Messages API request that references the file fails. That is the effect you can count on. Expiry isn't a guaranteed-deletion control, so "expired" should not be read as "guaranteed deleted" when you decide how data is handled. Before relying on expiry for that purpose, read the File expiration topic in Anthropic's Files API documentation on platform.claude.com.